**`MCP_INSPECTOR_SECRET_KEY_FILE` and the other no-keychain options in the MCP Inspector**

`MCP_INSPECTOR_SECRET_KEY_FILE` is the preferred way to give the MCP Inspector a generated key that encrypts its secrets file on a host with no OS keychain. It points to a file holding the passphrase, whereas `MCP_INSPECTOR_SECRET_KEY` carries the passphrase directly.

```bash
MCP_INSPECTOR_SECRET_KEY_FILE=~/.config/mcp-inspector/secret-key mcp-inspector
```

Encryption does not remove all exposure, and secrets on disk still carry moderate risk. Setting `MCP_INSPECTOR_SECRET_STORE=memory` writes no secrets to disk, at the cost of entering them again every session.